Either `cmek_key_disabled` or `cmek_key_network_blocked` in a Plugins API error means that the Claude Enterprise organization's customer-managed encryption key is unavailable. Each code is sent with status `400`. While the key is unavailable, archive downloads, plugin creates, version creates and served-version changes return one of them. Deleting a plugin in the library marketplace can also return `400 cmek_key_disabled`, and the plugin is then not deleted. Restoring the key clears these errors.